**Q: Our new technician has settled in nicely. Does the hiring-screener skill recommend anything else, or am I done?**

The hiring-screener skill in Anthropic's Small Business plugin recommends two follow-ups once a hire is settled. The first is to feed the outcome back into the hiring rubric by noting which criteria actually predicted performance and which turned out not to matter, so the next hire's rubric improves.

The second is to collect the questions the new person asked in their first weeks into a running list for the owner. The skill treats every question a new person had to ask as a gap in the knowledge base. It calls a new hire the best auditor of SOPs (standard operating procedures) the company will ever have, "and only for about a month."